**Is Claude's reasoning a one-time charge?**

*I paid for the thinking when Claude Opus 5.5 produced it, so follow-up messages shouldn't charge for it again. Or am I missing something?*

You are missing the input side. Claude Opus 5.5 keeps earlier thinking blocks in the context, so thinking billed as output on one turn returns as input on the next, alongside the earlier prompt and answer. If the first turn used 3,000 thinking tokens, those 3,000 tokens are input on the second. Whether this happens depends on the model, since a block that the Claude API strips or drops isn't billed. Prompt caching reduces the repeat cost by billing earlier turns, thinking included, at the cache read rate, which varies from model to model.